Amara plans to restrict downloads from SSH hosts and WSL across a Windows and macOS fleet through her MDM (device management) profile. Her organization also uses the Admin Console for Claude Desktop on 3P, and she needs to know which value will win.

The key is `remoteFileDownloads`. She updates all devices first, because older versions can lose settings. If MDM already sets the connection keys, `remoteFileDownloads` goes beside them, since on Windows and macOS machine policy hides per-user policy.

Precedence depends on what else the profile holds. When the key stands alone or beside app-behavior keys, the MDM value wins over the console. Otherwise, a bootstrap server or console that omits the key wins. A profile holding only this key also marks the device as managed.